**Swapped Opus 5.5 for Fable 5.2, no errors at all, but latency and answers look different. We never set effort. Could that be it?**

It's a likely contributor. The `effort` parameter controls how deeply the model thinks, and the defaults differ: Claude Opus 5.5 uses `medium`, while Claude Fable 5.2 uses `high`. A Messages API request that omits `effort` therefore runs one level higher after the switch. Nothing fails, so the only signs are changes in cost, latency, and results.

Set `effort` explicitly in your requests. Then repeat your effort sweep, comparing levels on your own evals, to choose the level for Claude Fable 5.2.